The agent panel in Claude Code, which lists an agent team's teammates below the prompt input in in-process mode, hides idle rows without stopping the teammates behind them. Idle rows hide 30 seconds after the whole panel goes idle and reappear on the teammate's next turn. Sending the teammate a message by name brings a hidden row back. When more than three teammates are idle, the surplus rows collapse into a single `N idle agents` row, which Enter expands. Teammates are independent Claude Code instances under a lead session; agent teams are experimental and disabled by default.